**A pre-warmed clone that loses its refs**

Refs can vanish from a clone that you prepared for a runner in a Claude Code self-hosted environment (public beta, Team and Enterprise plans). This affects runners started with `--use-anthropic-git-proxy`, which clean up `.git/` ahead of every session. That cleanup deletes `.git/reftable/` while leaving `.git/refs/` in place, so a clone created in git's `reftable` format comes out without its refs. The ref format that survives, and the one to use when pre-warming a clone for these runners, is `files`.